**When exactly do the Resumable Messages refusal rules apply to my request, as opposed to the ordinary ones?**

For a Claude API request that enables Resumable Messages (beta, header `resumption-2026-10-08`), two situations bring them in. One is a response that ends in a `refusal` stop. The other is a request that uses server-side fallback. In either case, follow the Resumable Messages rules on refusals and fallback. The general "Refusals and fallback" guidance can say something different, and where the two conflict, the Resumable Messages version takes priority. One concrete difference is the token: with Resumable Messages, the resumption token in `stop_details.resumption` replaces the fallback credit token and gives the same credit.